Customers of a travel-planning app sometimes see a banner reading "indeterminate" when the assistant cannot finish a step. The front end copies that word straight from the agent's event stream, and support keeps getting asked what it means.

The word is a `reason_code` from Claude Managed Agents. Under the `auto` permission policy, where the server evaluates each tool call, `ask` and `deny` outcomes include this code inside `evaluation.evaluated_permission` on the tool-use event. Values include `high_risk` and `indeterminate`.

A `reason_code` is intended for client code to branch on and to keep in audit records. It is not text to show end users. The fix has two parts. The backend stores the raw code alongside the event in its audit log. It also branches on the code and the outcome to choose what happens next, and the traveler sees a message that the app's team wrote in its own words.